**An upload that adds nothing**

Ben, a developer at a transit authority, keeps one plugin at the top level of its repository, together with a small marketplace file that lists it with the source `./`. His administrator uploads the repository's ZIP, and nothing is added.

Claude for Government expects each plugin in a marketplace archive (a zip holding several plugins) to sit in its own subdirectory that the marketplace listing points at. A listing entry whose source is the archive root itself, `./`, is not supported and adds nothing.

For a repository laid out as a single plugin with its own marketplace file, the fix is to remove the marketplace file and upload the repository as one plugin. Ben deletes that file and zips the plugin again. The administrator opens the **Plugins** card under **Settings > Config**, clicks **Add plugins** and drops the new zip.